The `content` array of a message returned by the Anthropic PHP SDK starts with one or more thinking blocks whenever Claude thinks, and the `TextBlock` holding the answer follows them. Code therefore iterates and tests each block's type before touching its properties. `$block instanceof ThinkingBlock` does the test and narrows the type for PHPStan, the static analyzer, while `$block->type === 'thinking'` is a working alternative.

```php
use Anthropic\Messages\ThinkingBlock;

foreach ($message->content as $block) {
    if ($block instanceof ThinkingBlock) {
        echo "Thinking:\n{$block->thinking}\n\n";
    } elseif ($block->type === 'text') {
        echo "Answer: {$block->text}\n";
    }
}
```